# Questions and answers: Claude Code startup behind a Claude apps gateway

*Where does a gateway client get its managed settings?*

A Claude Code client signed in through a Claude apps gateway fetches its settings from the gateway, and the session doesn't start until that fetch returns.

*Does `forceRemoteSettingsRefresh` control the wait?*

No. Gateway clients wait for the startup fetch whether or not the key is set. The key is the managed setting for fail-closed startup:

```json
{
  "forceRemoteSettingsRefresh": true
}
```

When it is active in a session that fetches server-managed settings (organization policy for Claude for Teams and Claude for Enterprise), the CLI blocks until fresh settings arrive and exits if they don't. Sessions that don't fetch server-managed settings start without waiting.

*What does `Cloud gateway session expired — run /login to reconnect.` mean?*

The gateway answered an attended interactive launch with a `401` while `forceRemoteSettingsRefresh` was off, which means the gateway has ended that sign-in. Claude Code prints the message and opens the session signed out of the gateway. It stays signed out until the user runs `/login`.

*What about other failures?*

If the fetch fails in any other way, the client exits with an error. It also exits when the fetch fails in any other kind of launch, apart from a `claude auth` subcommand.

*If the client exits because credentials expired, how does the user get back in?*

By running an authentication subcommand:

```bash
claude auth login
```

The `claude auth` subcommands are exempt from both the gateway startup exit and the `forceRemoteSettingsRefresh` check, so re-authentication remains possible when expired credentials are why the fetch fails.